**Worked Example: Checking Three Requests Against Messages API Size Limits**

Suppose a developer has prepared three requests for Anthropic's Messages API, measuring 25 MB, 90 MB and 140 MB. The limits to check are 128 MB on the native Claude API, 32 MB on Microsoft Foundry and 20 MB on Amazon Bedrock. The native figure is the one Anthropic raised; it was formerly 32 MB, and the increase also applies to the Token Counting API. Platforms other than the native Claude API keep their original limits, which run from Amazon Bedrock's 20 MB up to Microsoft Foundry's 32 MB.

**The 25 MB request.** It fits on the native Claude API, and it would have fit under the old 32 MB limit as well. Microsoft Foundry's limit also leaves room for it. On Amazon Bedrock it is 5 MB too large.

**The 90 MB request.** Here the increase changes the outcome. The request is well over the former 32 MB ceiling but within 128 MB, so its size is acceptable on the native Claude API. It exceeds the limits on both Microsoft Foundry and Amazon Bedrock.

**The 140 MB request.** None of the three limits accommodates it. On the native Claude API it is 12 MB over, and a request past the limit gets a 413 `request_too_large` error. An oversized request to the Token Counting API meets the same error.